**Skipping the hand-written tool schema**

A developer who has a working function such as `get_current_datetime` and does not want to write its JSON schema by hand has an easier route. The function's code goes into a chat, together with Anthropic's documentation on tool use as context and a request for a JSON schema for tool calling. The schema that comes back is then pasted into the code file. The chat partner doing this work is Claude itself, for example in a new chat on Claude.ai.